**Filling the screen while an agent thinks**

A person watching a Claude API agent should not face an empty screen during thinking. The interface can name the current tool on its own, for instance "Searching the ledger…", with no change to the request. It can also ask the API for content through the thinking `display` field, set to `"summarized"` or to `"updates"`, a beta that needs the `thinking-display-updates-2026-08-18` header. On Sonnet 5.5, at high effort or lower, the opening think can be skipped instead of shown, at some risk to accuracy. That thinking type is `between_tools`.